Reviewing a colleague's pull request, Jonas notices that a request for creating a group in their Claude Enterprise tenant leaves out the version header that he expected to see. He is about to mark it as a bug.

It isn't one. For Create RBAC Group in the Claude API, `POST /v1/organizations/rbac_groups` (RBAC is role-based access control), `anthropic-version` is an optional string header, so a request may include or omit it. If the team prefers to state a version explicitly, the documented example for this endpoint sends the value `2026-10-21`:

```bash
curl https://api.anthropic.com/v1/organizations/rbac_groups \
    -H 'Content-Type: application/json' \
    -H 'anthropic-version: 2026-10-21' \
    -H "Authorization: Bearer $ANTHROPIC_API_KEY" \
    -d '{"name": "Engineering"}'
```

Jonas can suggest the header as a choice and leave the merge unblocked. The endpoint is in beta and works for Claude Enterprise organizations only.